**Voice mode in the Claude apps**

Voice mode is the Claude feature for holding a complete spoken conversation. The user says a prompt aloud and hears Claude's response, with no need to type or read, which helps when the hands are busy. Typical uses include a briefing on the coming day while getting ready, exploring a new topic during a commute, a workout or chores, thinking out loud to develop ideas when typing would be too slow, and practicing for interviews or important conversations through natural dialogue.